**We use `task_budget` with the Messages API and are moving to Claude Managed Agents. Where does that setting go there? Same question for Claude Code.**

It has no place in either product. Task budgets, the beta feature that gives Claude an advisory token allowance for an agentic loop, aren't available in Claude Managed Agents, Claude Code or Cowork. They work through the Messages API, with a supported model and the `task-budgets-2026-03-13` beta header.

To cap spend in Managed Agents, use session budgets instead. Any agent loop that you keep on the Messages API can go on setting `task_budget` inside `output_config`.